A problem at Anthropic or at a cloud provider could be behind encryption keys failing at several Claude API organizations at roughly the same time. In that situation the two key events from organization webhooks (beta), `external_key.failed` and `external_key.recovered`, might not reach you, and the usual emails might not either. An organization with customer-managed encryption keys (CMEK) therefore needs other signals: a regular catch-up on missed events, plus alerts on the Messages API errors `cmek_key_unreachable`, `cmek_key_network_blocked` and `cmek_key_disabled`.